Content on a WordPress site is covered by three groups of tools in one Claude marketplace listing. For content items, the tools are `wpcom-content-items-create`, `wpcom-content-items-delete`, `wpcom-content-items-get`, `wpcom-content-items-list` and `wpcom-content-items-update`. Terms have a matching five: `wpcom-content-terms-create`, `wpcom-content-terms-delete`, `wpcom-content-terms-get`, `wpcom-content-terms-list` and `wpcom-content-terms-update`. Content types have two, `wpcom-content-types-get` and `wpcom-content-types-list`. The three groups belong to the WordPress plugin for Claude, which builds and manages WordPress sites through conversation.